`anthropic.access` is an example name for the scope that an Okta service app requests in Claude API Workload Identity Federation. The Okta custom authorization server needs at least one scope that the app can request, and it also needs an access policy with at least one rule permitting the app to request that scope. A `client_credentials` request that includes no granted scope is rejected by Okta.